`client.Beta.Organization.TelemetryDestinations.Test` is a beta method in the Anthropic Go SDK that tests a telemetry destination. Its arguments are a context, the `destinationID` string and an `anthropic.BetaOrganizationTelemetryDestinationTestParams` value. It sends POST /v1/organizations/telemetry_destinations/{destination_id}/test and returns `*anthropic.BetaTelemetryDestinationTestResponse` and an error. Assuming `client` is the SDK client and `ctx` is a `context.Context`:

```go
var body anthropic.BetaOrganizationTelemetryDestinationTestParams
result, err := client.Beta.Organization.TelemetryDestinations.Test(ctx, destinationID, body)
```